Stating intent in a prompt means naming the larger task, the audience, and what the output enables before making the request. Claude Fable 5 tends to perform better with this context, since it can link the task to relevant information rather than inferring the intent itself. The benefit matters especially for long-running agents that draw on multiple workstreams. A template:

```text
I'm working on [the larger task] for [who it's for]. They need [what the output enables]. With that in mind: [request].
```